**Q: We have an undocumented recovery mode that loosens some checks on purpose. Will Claude just report it as a defect, and what happens if our config is too big to analyze fully?**

The Configuration Interaction Audit in the Claude Security plugin tells Claude to pause and ask in both situations. When a combination might be a deliberate escape hatch, such as a test, migration or recovery mode, and nothing documents its joint effect, Claude asks the user before reporting it as a finding, since it might still be intended. When the set of security-relevant options, or a single guard (the condition under which a check runs), exceeds what can be exhaustively enumerated, Claude asks which mechanisms to prioritize, ordering them by exposure and never alphabetically.